**Personal connectors in Slack group DMs and one-to-one DMs**

Personal connectors, the tools on a user's claude.ai account, behave differently in the two kinds of Slack direct message in Claude Tag. In a group DM, Claude uses them only after the user allows it, and only for that user's own requests. In a one-to-one direct message with Claude, they apply on their own, since that conversation runs on the user's own claude.ai account.